**Q: The competitive-brief skill has both a Competitor Overview and a Positioning Analysis. How do they differ?**

In the competitive-brief skill of Anthropic's product-management plugin, the Competitor Overview is a profile written for each competitor. It holds a company summary (founding, size, funding or revenue if public, and target market), the product positioning in terms of how the company describes itself and whom it targets, and recent momentum such as launches, funding, partnerships and customer wins.

The Positioning Analysis looks more closely at how each competitor positions itself, breaking that into four elements: target customer, category claim, key differentiator and value proposition. Positioning therefore appears in both, as one item among several in the overview and as the whole subject of the Positioning Analysis.